**Q: My manager doesn't trust the LLM-graded "readability" score in our Claude API eval. How do I show that the judge is any good?**

Calibrate it against people. Take a few dozen cases that a human labelled independently, run the judge model on the same cases, and report how often the two agree.

Look at agreement on the clear-cut cases. If it is well below about 90%, the judge prompt needs another iteration before its scores can steer changes to your prompt or configuration.

Readability is a taste metric, one that a programmatic check can't see. The agreement figure is what lets a cautious owner like your manager trust such a judge-graded metric at all, so bring that number to the conversation.